**Q: How do I kick someone out of our org through Anthropic's API, and is there any case where it refuses?**

Use the Remove User endpoint of Anthropic's organization API, which removes a member from the organization:

```
DELETE /v1/organizations/users/{user_id}
```

Replace `{user_id}` with the ID of the member you want to remove. One documented case where the call fails is when that user is the organization's only member. The request then returns the `cannot_remove_last_member` error with HTTP status 400, and you need to add another member before this one can be removed. The Users API also defines a `UserRemoveResponse` object, whose `type` is always `"user_deleted"` and whose `user_id` holds the ID of the User.